**Q: I'd rather not open a public URL on my server just to get Zoom events. My understanding is that WebSockets avoid that. Do they?**

Yes, according to the security comparison in the Zoom plugin guide "Retrieve Meeting Details and Subscribe to Events." Zoom WebSockets need no exposed endpoint: your code opens the connection to `wss://ws.zoom.us/ws` and receives events over it. Webhooks, by contrast, require a public endpoint plus signature verification, which means checking a signature on incoming requests before processing them. The guide also notes a cost on the WebSocket side. Setup is more complex because Server-to-Server OAuth is required, while webhook setup needs just the endpoint URL.